Farid builds a web app directly on Windows, with no Linux layer, and his project's helper scripts are written for Bash. He notices that his coding assistant runs its shell commands through PowerShell. His teammate Lena, who works inside WSL, wonders whether she is missing a prerequisite as well.

The explanation is how Claude Code chooses its shell tool, the tool through which it runs commands. On native Windows, Git for Windows is recommended because it lets Claude Code use the Bash tool. When Git for Windows is absent, Claude Code uses PowerShell as its shell tool instead, which is what Farid sees. He can install Git for Windows from https://git-scm.com/downloads/win to make the Bash tool available. Lena has nothing to add, because WSL setups do not need Git for Windows.